**Q: We got approved for a Cyber Verification Program tier last month. I assume that covers the three security services we sell to clients?**

No, a tier approval in Anthropic's Cyber Verification Program (CVP) covers internal use only. Security work for your customers, or a product they use, counts as external use, and each service or product needs its own approval. With three offerings, you would apply three times.

The order matters: you can apply for external use in the Verification Portal (portal.anthropic.com/programs) only once your organization is approved for a CVP tier, which you now are. Services and products approved under the Anthropic Cyber Defender Partner Addendum must also meet the Anthropic Cyber Defender Program Requirements, so review those for each offering.